**Q: In a Claude apps gateway policy, I assumed the `cli` key only affects people running Claude Code in a terminal. Half my team uses the IDE extension. Are they left out?**

They're included. Settings under a policy's `cli` key in `gateway.yaml` cover terminal sessions, IDE extension sessions, and Agent SDK sessions. An `env` entry such as `CLAUDE_STREAM_IDLE_TIMEOUT_MS` placed under `cli` reaches all three kinds of session for the developers that the policy applies to.

Claude Desktop's Code tab isn't in that list. Covering it is a separate question of choosing between the `cli` and `code` keys, so review that choice if any of your developers work in the Code tab.